Halfway through debugging a car-repair estimate assistant, a developer goes looking for the session her app started an hour earlier, and the Claude API no longer shows it. She suspects a cleanup script deleted it and is about to recreate everything by hand.

Deletion is not the first thing to suspect. On Claude Platform, a missing agent, session or file usually means that the current token is scoped to a different workspace from the one that created it. An interactive login token covers at most one workspace, and the API shows only that workspace's resources.

One command in Anthropic's `ant` CLI displays the active workspace:

```sh
ant auth status
```

If it names a workspace other than the one where the session was created, she switches to the saved login, or profile, for the right one with `ant profile activate <name>` and looks again.